An artifact's `id` stays constant while its `version_id` changes. Artifacts are versioned documents, such as code or Markdown, that the assistant generates or updates in a claude.ai chat, and one artifact can be revised across multiple assistant turns in the same chat. Get chat messages, the Claude Compliance API endpoint that returns chat content to Claude Enterprise organizations, shows each revision in the `artifacts` array as a new `version_id` under the same artifact `id`.